**Q: Doesn't the API key alone tell Claude which workspace a request belongs to? My Go code only sets the key.**

Not for every key. If you use the Anthropic Go SDK with a personal key or a service account key that is scoped to the organization, you have to name the workspace yourself. Put the workspace ID in the `anthropic-workspace-id` request header. The Go SDK has a per-request option for selecting the workspace.

So check two things about your key: whether it is a personal or service account key, and whether its scope is the organization. When both are true, setting only the key, through `option.WithAPIKey` or `ANTHROPIC_API_KEY`, leaves out the workspace header that your Claude API requests need.